**Retrieving deliverables after a sandbox exits**

To collect what an agent produced after its self-hosted Claude Managed Agents (beta) sandbox is gone, have the spawn script that launches the sandbox make a per-session folder on the host. Any host directory you pick will do as the parent; `/host/outputs` is used here. The folder, named after `ANTHROPIC_SESSION_ID`, is attached through this `docker run` option:

```bash
-v "/host/outputs/$ANTHROPIC_SESSION_ID":/workspace
```

Expect more than deliverables in it, since mounting at `/workspace` also captures intermediate files and the downloaded `skills/` tree.